**Status messages on the Cloud environments admin page**

The **Cloud environments** admin page, at claude.ai/admin-settings/cloud-environments, lets an Owner post a status message on a Claude Code self-hosted environment. Use it before a restart of the runners, the processes executing cloud sessions in your network, when that restart will interrupt sessions. Members see the message at claude.ai/code in their sessions in that environment. The Owner should set an expiry with the post, or remove the message once the runners are back. Self-hosted environments are in public beta on Team and Enterprise plans.